A backend developer has notebook functions that build a request, send it to Claude and return the answer. He wants to move them into a test harness and is unsure how much of the code has to change.

In the Retrieval Augmented Generation (RAG) cookbook of Anthropic's claude-cookbooks repository, the change is small. The end-to-end evaluation config, `promptfooconfig_end_to_end.yaml`, has 3 prompts, and each corresponds to a method. These prompts are prompt functions, which means code that returns the prompt to be used.

The functions are identical to those in the `guide.ipynb` tutorial notebook, with one exception: instead of calling the Claude API, they just return the prompt. The Promptfoo evaluation tool then handles the orchestration of calling the API and storing the results. To follow the same pattern, the developer would keep his prompt-building code and remove the API call.